A controller at a wholesale nursery keeps repeating the same background whenever she starts a new analysis: how her company thinks about its seasons and which orders count toward a total. She wants to explain this a single time.

The Motley AI plugin for Claude lets users save business context once, so that later analyses reuse the same definitions. This fits with how the plugin works overall, since Motley gives Claude a governed semantic layer of shared metric definitions, dimensions and table relationships over a connected business database.

For the controller, the step is to save her company's context in Motley. An analysis she runs next month then reuses the same definitions as the one she runs today. The plugin's tool list includes one named `save_memory`.